An IT consultancy built one script to manage permitted networks for Claude across its clients: a bakery chain, a theater, a surveyor and a printer. It works for some and is refused for others, no matter which key is used.

The Admin API's IP allowlist endpoints (beta, header `admin-ip-allowlist-2026-10-22`) don't serve every organization or every origin. The response explains the refusal:

* **403 or 404:** A cloud platform manages the organization, and the endpoints aren't available there.
* **400 `organization_type_not_supported`:** The type isn't served, for example an organization no longer on Claude Enterprise. The credential must come from a Claude Console or Claude Enterprise organization.
* **403 `ip_allowlist_changes_disabled`:** Anthropic sets this list. Reading works, replacing doesn't, and the client should contact Anthropic support.
* **403 `sandbox_egress_restricted`:** The request came from a Claude sandbox with restricted network access. It must be sent from outside the sandbox.